**Q: If I set guests to Full access, will Claude Tag treat our Grid-shared Slack channel like a normal one?**

It won't. Setting **How should Claude work in channels with guests** to **Full access** for the channel's scope, which only a Claude organization Owner can choose, removes the guest check and its refusal. A channel shared across Enterprise Grid workspaces still behaves differently from a single-workspace one. If the workspaces connect to different Claude organizations, Claude Tag refuses with "This channel is shared among several Claude workspaces, so Claude cannot respond here." If they all share your one Claude organization and **Respond in all channels** is on, Claude replies, but with only your organization's default access and settings.